`provenance` separates the system prompt marker from ordinary messages in this sample Cowork transcript from the Claude Compliance API local session messages endpoint (Claude Enterprise, sessions on users' machines). The first record, abridged:

```json
{
  "role": "user",
  "model": null,
  "provenance": { "type": "synthetic_marker" },
  "content": [
    { "type": "text", "text": "[system prompt content not shown]", "truncated": true }
  ]
}
```

The user and assistant messages that follow it in the sample have `provenance: null`, and each assistant message names its serving model in `model`, here `claude-opus-5-6`.